A workshop instructor is writing the "install this before class" email for attendees who will run Anthropic's road trip planner quickstart, a Claude Managed Agents app in the `anthropics/claude-quickstarts` repository. The list has four tool and account items: Node 20 or later, the `ant` CLI 2.0 or later, `jq`, and Anthropic auth for an organization with Managed Agents access. The CLI installs with:

```bash
brew install anthropics/tap/ant
```

For auth, attendees either run `ant auth login` once or use an API key from platform.claude.com.

The agent calls two vendor APIs, so each attendee also needs two free keys. The National Park Service API key is emailed instantly (https://www.nps.gov/subjects/developer/get-started.htm), and the Windy Point Forecast API key is available on a free tier (https://api.windy.com/point-forecast/docs).